**Troubleshooting questions for Anthropic Sandbox Runtime**

Anthropic Sandbox Runtime (`srt`) enforces filesystem and network restrictions on a command, as in `srt "curl anthropic.com"`. The following questions cover behavior that users may meet.

**Why can a program on Linux not reach the internet even though its domain is allowed?**
One known cause is how `srt` routes traffic. It currently sets `HTTP_PROXY`, `HTTPS_PROXY` and `ALL_PROXY` to send connections through its proxies, and programs that ignore those environment variables cannot connect. The README lists `proxychains` support with `LD_PRELOAD` on Linux as future work, intended to intercept network calls at a lower level so that bypass is more difficult.

**What do `open` and `osascript` need on macOS?**
They, along with URL-opening helpers, require Apple Events and Launch Services open requests. The `allowAppleEvents` option re-enables these through `(allow appleevent-send)`, `(allow lsopen)`, and mach-lookups for three services: `com.apple.coreservices.appleevents`, `com.apple.CoreServices.coreservicesd` and `com.apple.coreservices.quarantine-resolver`. Applications launched this way run outside the sandbox, so the option removes code-execution isolation.

**Will macOS ask for consent once `allowAppleEvents` is on?**
That depends on the action. Scripting an application that is already running via Apple Events is additionally gated by TCC automation consent, a macOS consent control. Launching an application via `open` has no such gate.

**Why does `checkDependencies()` warn about where the package is installed?**
It returns a warning when the package copy is placed where a sandboxed command could rewrite it, such as `<project>/node_modules/` in a writable project. The warning is logged under `SRT_DEBUG` as well. Installing the package outside every allowed write path is the recommended placement.